**Reading versus updating inbox email notifications in Zoom Contact Center**

Fetching an inbox's list of email notifications and updating a notification use separate paths in the Zoom Contact Center API. For the list, the path ends in a plural: `GET /contact_center/inboxes/{inboxId}/email_notifications`, operation `Getinboxemailnotificationlist`. For an update, the final "s" is dropped and the method changes: `PATCH /contact_center/inboxes/{inboxId}/email_notification`, operation `Updateaninboxemailnotification`. The endpoint inventory in the Zoom plugin for Claude spells each operation ID with only its first letter capitalized.